Letting the lead agent keep working while subagents run is a harness design for Claude Fable 5.1 that lowers average time to completion on coding tasks. The lead is the agent that delegates, and subagents are the agents that receive the delegated work. Compared with forcing the lead to wait on each subagent, quality stays similar, and so do token usage and cost. The measure that improves is how long tasks take on average.